**Brave image search: approval and availability**

Brave image search in Claude Desktop on third-party (3P), version 20.10192.0 or later, normally runs without an approval prompt. Claude asks first in two cases: the user has set the search server to **Needs approval**, or `mcpPersistentAlwaysAllowEnabled`, the standing-approvals setting, is `false`. The feature is not available at all in Code sessions, when the administrator turns off web search or requires approval for it, or when the user has blocked the search server.